An administrator working out what Claude Code's OpenTelemetry export sends from Code Mode has two reviews to do. One covers raw Messages API body logging, controlled by `OTEL_LOG_RAW_API_BODIES`. The other covers tool data, because in Code Mode the backend can receive output that code read but never handed back to Claude. Setting just one of two variables is enough for that to happen: `OTEL_LOG_TOOL_CONTENT`, which puts tool content in trace spans, or `OTEL_LOG_TOOL_DETAILS`, which logs tool arguments and parameters.

```bash
export OTEL_LOG_TOOL_DETAILS=1   # or OTEL_LOG_TOOL_CONTENT=1; either one needs the separate review
```